A senior associate wants drafts that read like his firm's briefs, but he has little patience for blank questionnaires and isn't sure which files to hand over. The `cold-start-interview` skill in the litigation-legal plugin from anthropics/claude-for-legal tells Claude to offer defaults and to capture freeform overrides, so he can accept a suggested answer or replace it in his own words. At each section Claude also asks for seed documents, meaning the user's own material; the firm associate path, for example, covers a seed brief in house style. The request is meant to be non-pushy. Claude notes that sharing these documents sharpens every downstream skill, which gives him the reason to share a brief without pressing him to do so.